**Q: New to paid ads here. Once I have some ad drafts, can the Ads Creation & Copy - Automations.app plugin help with what comes next, like testing versions or checking my landing page?**

According to its Claude marketplace listing, it can. The plugin plans creative A/B tests, which compare versions of an ad's creative against each other. It audits landing-page message match, meaning whether the page that people arrive on says what the ad said, and it audits conversion tracking as well. Ads Creation & Copy - Automations.app also drafts retargeting copy, the text for ads aimed at people who have already interacted with you. The listing's verbs differ by task: the plugin drafts the retargeting copy, plans the tests, and audits the message match and the tracking.